**Granting both key roles to Anthropic from a shell**

Anthropic's service account needs two roles on a Google Cloud KMS key before the key can serve Claude's customer-managed encryption keys (CMEK) feature. Only the `--role` value differs between the two grants, so a Bash loop covers both once the placeholders are replaced:

```bash
for role in roles/cloudkms.cryptoKeyEncrypterDecrypter roles/cloudkms.viewer; do
  gcloud kms keys add-iam-policy-binding <your-key-name> \
    --project=<your-project-id> \
    --location=<region> \
    --keyring=<your-keyring-name> \
    --member="serviceAccount:anthropic-cmek-client-us@gcp-anthropic-cmek-clients.iam.gserviceaccount.com" \
    --role="$role"
done
```

Each pass calls the gcloud CLI command `gcloud kms keys add-iam-policy-binding` once.